Sometimes finished slides open on the wrong idea. A plate tectonics deck might need to begin with mountains, trenches and earthquakes and reach boundary types afterward, while still running 9 slides. Describing the new order, and the slide count to keep, in the same conversation is all the request needs. Claude Cowork with Claude Opus 5.5 then rebuilds the deck with the changed emphasis and returns a file that remains complete.